Data handling terms for async tools name one applicable endpoint on Claude Platform: `/v1/messages`, when the request has the wait tool or has tool results with `status: "running"`. Async tools are the Messages API feature that lets Claude go on working while a slow custom tool runs. Under those terms, such a request is eligible for zero data retention (ZDR), with restrictions for Covered Models and with message threads excluded from ZDR. It is not eligible for HIPAA.